**How to Assemble a Google Ads Search Campaign with Windsor.ai for Paid Media**

Building Google Ads Search campaigns, from keywords to ads and sitelinks, is one of the uses that the Claude marketplace listing gives for the Windsor.ai for Paid Media plugin. The steps below arrange its listed Google Ads changes in one possible order.

1. **Create the structure.** Ask Claude to create a Search campaign and its ad groups.
2. **Choose the keywords.** The plugin can add, pause or remove keywords, and it can add or remove negative keywords (terms to exclude).
3. **Add the ads.** It creates responsive search ads, sitelinks and callouts.
4. **Set the money.** Budgets, bidding strategies, target CPA (cost per acquisition), target ROAS (return on ad spend) and max CPC (cost per click) can all be set from the chat.
5. **Set the reach.** Locations, languages and ad schedules are available too.
6. **Build an audience list if one is wanted.** Customer Match lists are among the things the plugin builds.
7. **Turn it on.** Campaigns, ad groups and ads can each be paused or enabled.

Expect to approve the work as it proceeds. According to the listing, Claude asks for confirmation of every change, and anything newly created as a campaign, ad set or ad starts paused or as a draft. The same condition covers the listing's other launch use, Meta Ads campaigns for sales, leads, traffic or messages.